# Five misconceptions about multiagent sessions in Claude Managed Agents

These corrections apply to multiagent orchestration in Claude Managed Agents (beta, header `managed-agents-2026-04-01`), where one agent coordinates others within a session.

**"An agent must pick one mechanism."** The agent definition's `multiagent` block has a `type`, and `multiagent_20261001` allows subagents (agents it delegates to), dynamic workflows and an advisor together, each with its own on or off setting. Amazon Bedrock is the exception: it takes only the `coordinator` type and offers neither `multiagent_20261001` nor advisor models.

**"The developer writes the workflow."** The agent writes it. A dynamic workflow is a program that runs many agents in phases and combines their results, and the server executes it in the background as one workflow run. The workflow either defines its agents or picks from a list you provide. You follow the phases and can read every thread.

**"Enabling workflows decides when they run."** You choose which mechanisms are available, and you may limit the agent to agents you list, but the agent determines when to use them. The system prompt is where you tell it when a workflow run is wanted.

**"Any thread can ask the advisor."** The advisor is a model that gives guidance mid-turn, for example on a plan or in a final review, while one agent keeps doing the work. Only the session's primary thread can consult it, and billing follows the advisor model's rates.

**"Transcripts disappear when the work is done."** Sessions are stateful resources whose transcripts persist until you delete them. The feature is not eligible for zero data retention (ZDR), apart from self-hosted Managed Agents under Legacy ZDR.